A junior analyst at a brokerage has been asked for a first-time research report on Tesla and wants to know whether one prompt will produce the whole thing. With the initiating-coverage skill, part of the equity-research plugin in Anthropic's financial-services GitHub repository, it will not. The skill runs one task per request, which it says allows better quality control and review at each stage. She names the task she wants:

```
"Use initiating-coverage skill, Task 1 for Tesla"
"Do Task 2 of initiating-coverage for Tesla"
"Run Task 3 for Tesla using the initiating-coverage skill"
```

A full initiation report takes five separate requests, from "Do Task 1 for Tesla" through "Do Task 5 for Tesla". After each task delivers its outputs, she reviews them and then asks for the next one. The skill tells Claude never to chain tasks together automatically.